**Q: A colleague said AI helps engineers fix more "papercuts." I'd never heard the word used for software. What does it mean, and where does that claim come from?**

In Anthropic's 2026 Agentic Coding Trends Report, "papercuts" are minor issues that improve quality of life when fixed but are typically deprioritized. The report says engineers reported fixing more of them because AI made addressing them feasible. The observation appears in the report's account of internal research at Anthropic, next to the finding that about 27% of AI-assisted work consisted of tasks that wouldn't have been done otherwise. It reflects what engineers reported about their own work.